**Q: Is spoken chat with Claude English-only? And if other languages exist, do I need a paid plan or the phone app?**

Claude voice mode is not limited to English. It supports many more languages, and that support covers all plans (Free, Pro, Max, Team, and Enterprise) on Claude Mobile, Claude Desktop, and the web. Neither a paid subscription nor a particular platform is required.

Be aware that support for languages other than English is in beta, and voice mode as a whole is also a beta feature. To choose a language, open Settings > General and find Voice > Language, or ask Claude to switch languages during a voice conversation.